**The Claude Cookbook's Agent SDK series**

The Agent SDK series in the Claude Cookbook is a sequence of recipes for the Claude Agent SDK. Every recipe in it takes the form of a Python notebook. The series opens with a simple research agent and advances to sophisticated multi-agent systems, so the agents that a reader works with grow in complexity from the beginning of the sequence to the end.